# A seed memory in the Deal Desk workshop: Tessaro Controls

Deal Desk is workshop sample code in the `production-ready-agent` folder of the anthropics/cwc-workshops GitHub repository. It is a chat-first interface over a multi-agent mergers and acquisitions (M&A) research team, built on the Claude Managed Agents API. A coordinator agent delegates to four research sub-agents in parallel, reads prior-deal lessons from a memory store, and emits a graded investment thesis. The sample is not maintained, and all of its companies and financials are fictitious.

The `seed/` directory holds shared workshop assets, memory entries among them. One of these entries, `production-ready-agent/seed/memories/tessaro.md`, is a prior-deal record meant for the coordinator's memory store. It is headed "Tessaro Controls - CLOSED (2024)" and has three short parts.

The first part identifies the deal. Tessaro Controls, an invented company, is described as a mid-market PLC/SCADA (industrial control systems) vendor with $42M in revenue. It was acquired at 8.9x EV/EBITDA, the ratio of enterprise value to earnings before interest, taxes, depreciation and amortization.

The second part records what worked. The founder stayed 18 months, the channel overlap with the platform was real, and cross-selling reached 140% of plan in the first year.

The third part turns that history into a rule for later deals: "when management retention is contractually locked AND channel overlap is provable in diligence, lean PURSUE even at top-of-range multiple." The capitalized AND makes the rule a joint test. A high price is tolerated only when managers are bound by contract to stay and the overlap in sales channels can also be demonstrated during due diligence, the investigation of a target before purchase.